A 30% understatement of receivables came from limiting a QuickBooks aging call to ten customers. Setting `top_n = 10` produced a `summary.totalReceivables` of USD 25,907.38, against USD 37,054.65 for the unconstrained call on that same ledger and day. The constrained result also showed the 91+ day bucket as empty when it really held USD 467.00, which hid the book's one genuinely bad debt without warning. Anthropic's Small Business plugin records the measurement in `quickbooks-report-traps.md`.